Long-horizon work and complex agentic tasks were the focus of a Claude model that shipped on February 5, 2026, which Anthropic then described as its most intelligent for those jobs. One limitation matters to any Claude API integration that writes the first words of the assistant's turn itself: prefilled assistant messages are unsupported on this model. The model is Claude Opus 4.6.